**What the QuickDesign skill does inside Claude Code**

The QuickDesign skill, bundled with the `@quickdesign/cli` npm package, acts as a bridge between plain-language requests and the command-line tool. Once it is installed in Claude Code, requests such as "generate a UGC ad for this product page" or "analyze Kizik's recent ads" route through the skill. The skill then calls `quickdesign …` commands on the user's behalf.